`web_fetch` reports a disallowed host, while `web_search` filters it out. In a Claude Managed Agents (beta) cloud environment with `limited` networking, both tools are subject to the `allowed_hosts` list even though they run on Anthropic's servers. Fetching a URL whose host the list does not match gives the agent an error result. A search simply omits results that come from unmatched hosts.